A developer reads some failing eval cases for a Claude-powered app, adjusts the code to fix them, scores the app on those very cases and sees the number rise. That rise can be self-deception, because the cases that guided the changes also judged them. The `/claude-api hillclimb` workflow for hill-climbing on an eval warns against this mistake, which is tuning on the same cases used for scoring.